A structural biologist reviewing a colleague's de novo binder run wants to know what it looks like when quality checks actually influenced the result rather than decorating the final report. Anthropic's Binder Gauntlet guide offers two examples. Claude might drop a candidate because it has a deamidation site in the interface with the target. Or Claude might redesign a candidate that has a hydrophobic free face.

Either event in the transcript shows the binder-gauntlet skill's checks changing a selection, which the design brief requests: use the skill at every selection round and let its cheap checks alter what is kept, dropped or redesigned. The contrasting case is a run in which Claude only wrote the checks up at the end. She can also look in `report.md`, which records where the checks changed a decision.